**Q: I heard documents from the Claude for Manufacturing plugin have leaked internal information before. That was hourly rates ending up on a quote, wasn't it?**

No. The plugin's `secret-config.md` says both of its outbound documents have leaked, and that neither leak was a rate. Those two documents, the only ones the plugin produces that leave the plant, are the customer quote and the supplier RFQ (request for quotation) package.

In the first case, a note inside the customer's quote explained which margin rule had been applied and revealed that a different rule existed for another, named customer. In the second, the package going to the incumbent supplier's competitors contained the incumbent's unit price and PO number.